Dozens of students chat at once with a music school's lesson-scheduling assistant, which is written in C# on the Anthropic SDK. In the traces, their Claude calls are interleaved, and the developer can't tell which belong to the same chat.

A conversation ID solves this by tagging the calls of one conversation in the SDK's OpenTelemetry traces. Set it with `WithOptions` and a C# `with` expression, then call through the client that `WithOptions` returns:

```csharp
var conversation = client.WithOptions(options => options with
{
    OpenTelemetryRequest = new() { ConversationId = "conv_42" },
});
var message = await conversation.Messages.Create(parameters);
```

Here `client` is an `AnthropicClient`, `parameters` holds the message request, and `"conv_42"` identifies one student's chat. The ID goes in `ConversationId` on the `OpenTelemetryRequest` option. Every call in that chat should be made through `conversation`, with a different ID used for the next student's chat.